An engineer at an online tutoring company wants a console line each time a participant's audio state changes during a lesson, with the person's ID and the new state.

In the Zoom Windows Meeting SDK, the listener callback `onUserAudioStatusChange` delivers these changes as a list. The Zoom plugin's architecture guide handles it as follows:

```cpp
void AudioEventListener::onUserAudioStatusChange(IList<IUserAudioStatus*>* lstAudioStatusChange) {
    if (!lstAudioStatusChange) return;

    int count = lstAudioStatusChange->GetCount();
    for (int i = 0; i < count; i++) {
        IUserAudioStatus* audioStatus = lstAudioStatusChange->GetItem(i);
        unsigned int userId = audioStatus->GetUserId();
        AudioStatus status = audioStatus->GetStatus();

        std::cout << "[AUDIO] User " << userId << " status changed: " << status << std::endl;
    }
}
```

The function returns early when the list pointer is null. Otherwise it loops with `GetCount()` and `GetItem(i)`. Each item is an `IUserAudioStatus`, from which `GetUserId()` gives the user ID and `GetStatus()` gives an `AudioStatus` value.